After syncing her definition files, a developer on a museum audio-guide project needs one more thing: the identifier her server should use for the script-writing agent. She scrolls through terminal history looking for it.

Claude Managed Agents setups synced with `ant apply` (the `ant` CLI command that creates and updates agents and environments from files) record those IDs in `claude-lock.json`. Entries are keyed by the path that the plan printed, so the agent's ID sits at `resources["./agents/script-writer.md"].id`, and the environment's ID is found the same way.

The lockfile stays beside the definition files, and in a repository both are committed. Without it, the next `ant apply` creates duplicates. The running server should not depend on the lockfile, though: she copies the agent and environment IDs once into the app's own config or environment variables.